**Questions and Answers: Support, Field and Classroom Apps on the Zoom Video SDK for Android**

These answers describe three scenarios from the Android Video SDK guide in the Zoom plugin, a partner-built Claude plugin published in Anthropic's knowledge-work-plugins GitHub repository.

**Which scenario moves a conversation from text to video?**
That is "Support escalation with media". A customer support app starts in chat and escalates to live video.

**What accompanies the conversation into the video session?**
Session context and metadata come along, and their origin is the CRM (customer relationship management) record.

**Who shares video with whom in "Field operations collaboration"?**
Staff who are on site send their camera feed to experts who are remote.

**Does the field app have to take snapshots?**
No. Snapshots and logging are described as optional, and the scenario captures them using the event timeline.

**How does the "Education small-group Android client" arrange its screen?**
Its layouts are dynamic. They handle the active speaker, and they handle breakout-like flows.

**What does the education client show about recording?**
Two things appear in its user interface: the local recording policy and the consent state.

**How do the three scenarios differ in the information they handle besides video?**
The support app brings existing information into the session from the CRM record. The field app can optionally capture snapshots and logs through the event timeline. The education client displays recording policy and consent state in its UI, alongside its speaker and breakout-like layouts.